When several LLM instances work in separate conversation contexts, code has to coordinate them, and Anthropic has said that most designs do so in one of five ways. Its January 2026 article "Building multi-agent systems: When and how to use them" describes each with a short account of how it coordinates and when to use it. The five are named the generator-verifier, orchestrator-subagent, agent teams, message bus and shared state patterns.